A browser agent built on Claude Opus 5.6, on any Claude Fable model, or on any Claude Mythos model depends on a model that one hosting option does not list for the browser use tool (`browser_toolset_20260801`, which lets Claude operate webpages in your browser). That option is Microsoft Foundry (hosted on Azure). Microsoft Foundry (hosted on Anthropic) differs: its Messages API list for the tool includes Claude Opus 5.6 along with Claude Fable and Claude Mythos 5.2, 5.1, and 5.